# Troubleshooting: web search results crash the response parser

**Symptom:** code that reads a Claude Messages API response loops over the `content` of a `web_search_tool_result` block, works on most requests, and sometimes fails because the value is not a list.

**Cause:** that block has a `caller`, a `tool_use_id` and a `content` with two possible shapes. One shape is an array of `web_search_result` items, each holding `url`, `title`, `encrypted_content` and a `page_age` that may be null. The other is a single object whose `type` is `web_search_tool_result_error`.

**Fix:** test the shape before iterating, as in this Python snippet over the parsed JSON.

```python
for block in response["content"]:
    if block["type"] == "server_tool_use" and block["name"] == "web_search":
        print("search input:", block["input"])
    elif block["type"] == "web_search_tool_result":
        result = block["content"]
        if isinstance(result, list):
            for item in result:
                print(item["title"], item["url"], item["page_age"])
        else:
            print("search failed:", result["error_code"])
```

**Error codes:** `error_code` is one of `invalid_tool_input`, `unavailable`, `max_uses_exceeded`, `too_many_requests`, `query_too_long` or `request_too_large`.

**Related mistake, looking in the wrong block:** server tool calls appear as `server_tool_use` blocks, a type separate from `tool_use`. Such a block has an `id`, a `caller`, an `input` map and a `name`. The snippet checks `name` because `web_search` is only one of seven values; the others are `web_fetch`, `code_execution`, `bash_code_execution`, `text_editor_code_execution`, `tool_search_tool_regex` and `tool_search_tool_bm25`.

**Related mistake, confusing results with citations:** a `text` block can cite a web result with `web_search_result_location`, which carries `cited_text`, `encrypted_index`, `url` and a nullable `title` limited to 512 characters. The similarly named `search_result_location` has different fields: `cited_text`, `search_result_index`, `source`, `title`, `start_block_index` and `end_block_index`.